Halfway through a lesson in a language-tutoring app, a learner flips a switch from "gentle hints" to "correct every mistake." The developer's first idea is to swap the system prompt and resend the whole history to Claude Fable 5.2.

That approach is risky. Resuming a conversation after changing `system`, `tools`, or an earlier message can fail the prefix check on Claude Fable 5.2, and a failing request gets a 400 error.

Two safer routes exist on Claude Platform. The first is to put the new instructions in the newest turn: the app adds "From now on, correct every mistake" to the turn it is about to send. The second works where mid-conversation system messages are available, and there the app can append a system message with the new rule to the conversation. In both cases the original `system` value and the earlier lesson messages stay as they were.